What a package can do and when to use it are the two things in context before it is triggered. For one custom Skill, that text names three abilities (extracting text and tables, filling forms, merging documents) and a trigger: PDF work, or a user mentioning PDFs, forms or document extraction. The brief snippet follows the agent's core system prompt and belongs to `pdf-processing`, an example Agent Skill that is not Anthropic's pre-built `pdf` Skill.